**Is the organization ready for its own Cloud KMS key?**

Three questions tell an Anthropic organization whether it can start connecting a Google Cloud KMS key to Claude. Has the feature been turned on for the organization? Is the Compliance API on? Has Anthropic approved the organization for Access Transparency? If any answer is no, that item needs attention first, because each one is a prerequisite for customer-managed encryption keys (CMEK).